**DeleteCredential and ArchiveCredential in Claude Managed Agents**

DeleteCredential and ArchiveCredential are separate operations on a credential, an individual secret inside a vault that Anthropic manages in Claude Managed Agents (beta). The first deletes the credential using the `DELETE` method. The second archives it with a `POST` to an `/archive` suffix.

```
DELETE /v1/vaults/{vault_id}/credentials/{credential_id}           DeleteCredential
POST   /v1/vaults/{vault_id}/credentials/{credential_id}/archive   ArchiveCredential
```

Each has its own method in the Python and TypeScript SDKs: `client.beta.vaults.credentials.delete` and `client.beta.vaults.credentials.archive`.